A team with data retention requirements needs to know two things about its Claude traffic: whether the endpoint qualifies for zero data retention (ZDR), and whether the model brings any limits. For ordinary prompting, where an application sends messages and Claude generates a reply, the endpoint does qualify. The model still matters, because a category called Covered Models is subject to restrictions on that eligibility. The endpoint in question is `/v1/messages`, which belongs to the Messages API on Claude Platform.